Late on a Friday, Noor is staring at a web page that refuses to enter a code-protected video meeting. She has retyped the code three times and is sure it's right. Her page loads the meeting library from a CDN, and she typed the parameter names from memory.

The name of the parameter deserves a look. The Zoom Meeting SDK's Web Client View, the CDN integration that uses `ZoomMtg.*` callbacks, spells it with a capital W:

```
passWord
```

The Zoom plugin in Anthropic's knowledge-work-plugins repository puts this check in its list for web join failures and timeouts, in the reference "Forum-Derived Top Questions (Meeting SDK)". Noor should confirm the casing alongside the list's other items, such as ad blockers, CSP or corporate proxies blocking Zoom assets.